Dana runs the books for a small design agency. She already uses Claude during the workday and keeps her finance records on the Monk Finance Platform, and she wants to know whether the two can be connected.

They can, through a plugin called Monk. It is listed in the Claude plugin marketplace at claude.com/marketplace/plugins/monk, where it is described as an "MCP Server for interacting with Monk Finance Platform." An MCP server, in this case, is the connector that gives an AI assistant a set of tools for reaching a user's Monk instance.

To set it up, Dana opens that marketplace page and selects "Add to Claude," a link that opens in a new tab.